Marta installed a Claude Code plugin over a slow hotel connection. The plugin shows as enabled and some of it works, but its MCP server, which needs a few npm packages, does not. She assumed a broken install would have kept the whole plugin from appearing.

Claude Code handles this differently. When it copies a plugin into its cache, it also tries to install the Node.js packages that the plugin declares in `package.json`. If that install fails or is skipped, the plugin still loads, and the parts that need the missing packages may not work. An install that runs longer than 60 seconds is stopped and treated as failed, which fits Marta's connection.

A loaded plugin is therefore no proof that its packages arrived. Marta can run `claude plugin list`, or open `/plugin`, and look for a note about the dependency install.